**From tunnel creation to connectors**

Getting MCP servers added as connectors through a Claude Enterprise MCP tunnel takes work in claude.ai and work on infrastructure. Infrastructure comes down to deploying the tunnel stack, with Docker Compose for a Linux host or, for a Kubernetes cluster, one of Kustomize, `kubectl apply`, Argo CD, and Helm. That part falls to the engineer. Creating the tunnel and its tokens happens in claude.ai and is done by an Owner or Primary Owner.